**Pointing Claude at an image that was uploaded earlier**

After a product photo has been uploaded through the Files API, a later Messages API request can ask Claude about it by reference. The developer adds an image block to the user message and chooses the source type that is meant for Files API uploads. That source type is `file`. It sits beside `base64`, used for inline encoded data, and `url`, used for a linked picture, as one of three options for supplying images.